**A colleague opened a Smart Report link that I didn't know they had access to. Does Claude's Compliance API log when someone changes who can see a report?**

Yes, as `claude_insights_report_sharing_updated`. This activity records a change to who a Smart Report (an aggregate analysis of organization usage) is shared with. Sharing covers two things: which organization members may open the report by link, and whether they may open the rendering that attributes findings to individual members.

The change is made by an organization admin or by the delegate who ran the report, a member the organization allowed to run reports on a limited scope. Query it like this:

```
GET /v1/compliance/activities?activity_types[]=claude_insights_report_sharing_updated
```